A user who attaches a Leveraged Buyout (LBO) template, for example `LBO_Model.xlsx`, should get that same structure back, filled with their own data. This holds even if the workbook looks complicated or carries more features than required: Claude's instruction is to copy and adapt it, never to "build from scratch" or devise a layout of its own. Checking for such an attachment comes before any other modeling work. These instructions belong to lbo-model, a skill in the model-builder agent plugin of Anthropic's GitHub repository anthropics/financial-services.